A developer at a small tutoring company has put video calls into the company's website. Students complain that they can see only one face at a time, and on a few laptops the call stutters. She wonders whether these are two separate bugs.

They may share one cause. The partner-built Zoom plugin for Claude, kept in the anthropics/knowledge-work-plugins GitHub repository, includes a Zoom Meeting SDK Web reference titled "Web: SharedArrayBuffer and Gallery View". It says that many Meeting SDK Web issues that mention gallery view or performance are caused by missing cross-origin isolation, a state that the browser reports as `crossOriginIsolated === true`.

The claim covers many such issues, not all of them, so she should check before concluding. The reference's check is to look at `window.crossOriginIsolated` in the DevTools console, where it should be `true` for features that depend on SharedArrayBuffer.